**Finding the right place to manage a Claude payment**

Where someone bought a Claude Pro, Max, or Ultra plan decides where its payment details live. A person who subscribed in the iPhone or Android app pays through Apple's App Store or Google Play, so changing the payment method or locating a receipt happens in that store's account. A person who paid on the web handles the same tasks in Claude itself, under Settings > Billing.